The `Mcp-Name` header serves as a routing key for tasks in SEP-2663, the Model Context Protocol (MCP) Tasks Extension proposal created 2026-04-27. A task is an asynchronous handle that a server returns for a `tools/call` request. On the Streamable HTTP transport, clients set `Mcp-Name` to the task ID for `tasks/get`, `tasks/update` and `tasks/cancel`. Transport intermediaries and load balancers can then send subsequent requests about that task to the server instance holding its state, which is typically required for correctness. SEP-2663 is Final and records the design as accepted; the current specification governs.